**Q: Where does the migration plan get written when Claude audits a repo with single-agent-loop-kit, and is it finished after the audit?**

Claude copies the template `templates/PLAN.md` to `single-loop/PLAN.md` and fills it in there. It is mostly complete after Step 0, the audit, with two exceptions. "Evals" is left for step 1, which fills it in. "Changes" is filled in over time, as each change is made. Every other part of the template is written during the audit. In Anthropic's single-agent-loop-kit, the plan is the document the person reads, while the separate file `single-loop/inventory.tsv`, with one row per agent, serves as the backing record.